# Troubleshooting: surprises in SubQuestionQueryEngine output with Claude

These entries cover LlamaIndex's `SubQuestionQueryEngine` in Python, which decomposes a multi-document query into sub-questions. The evidence is the recorded run in the Claude Cookbook notebook "SubQuestionQueryEngine" (March 1, 2024), which configures Claude Opus 5.5 (`claude-opus-5-5`), uses tools named `uber_10k` and `lyft_10k` over the companies' 2021 10-K filings, and runs this code in Jupyter:

```python
response = await sub_question_query_engine.aquery("Compare the investments made by Uber and Lyft")
display(HTML(f'<p style="font-size:20px">{response.response}</p>'))
```

**One query produced many API requests.** This is how the engine behaved in the notebook. Each sub-question's answer has its own `POST https://api.anthropic.com/v1/messages` entry in the log, so a single question across several documents means several calls to the Claude Messages API.

**The answers don't line up with the questions.** The generated questions were printed with both Uber questions ahead of both Lyft questions, yet the answers alternated: `uber_10k`, `lyft_10k`, `uber_10k`, `lyft_10k`. Position in the log is not a reliable way to pair an answer with its question.

**The sub-answers discuss different kinds of things.** The word "investments" was read in more than one way. One Uber answer described business spending without figures: incentives, market expansion, research and development, marketing, hiring and new products. The remaining three gave financial amounts, such as acquisitions, securities purchases, term deposits and net cash from investing activities. Read the sub-answers before assuming that both companies were measured alike.

**The log shows sub-answers but no final comparison.** The final text is held in `response.response` and appears only when it is displayed. The `display(HTML(...))` line above renders it, using `HTML` and `display` imported from `IPython.display`.